**Q: Claude in Slack answers with "Claude Tag has been turned off for your Claude organization…". Who can turn it back on, and where?**

An Owner of your Claude organization can. The message means the **Enable Claude Tag in Slack** switch is off. That switch lives in Claude's admin settings, so the Owner goes to `claude.ai/admin-settings/claude-tag` and turns on **Enable Claude Tag in Slack** there. If you aren't an Owner, pass along the message text, the switch name, and that address to someone who is.